Priya, a backend developer making her first contribution to Anthropic's TypeScript SDK, has written a small utility function for internal use. She wonders whether to export it in case someone finds it handy, reasoning that an undocumented export commits nobody to anything.

The CLAUDE.md file of the anthropics/anthropic-sdk-typescript repository disagrees. Its client library design rules, which don't depend on the language, count anything a user can reach without going through a private or internal name as public, documented or not. Every public name has to be supported from then on. New things therefore start private and are made public on purpose, only when users need them.

The rules use "helper" to mean hand-written public code built on the generated client. A helper, constant, or option that only the SDK uses stays private, even if exposing it would be convenient. Priya keeps her function private.